**Q: I'm trying to list files through Microsoft Foundry. Do I put my key in an `Authorization: Bearer` header like on api.anthropic.com?**

On Microsoft Foundry, the request for List Files from the beta Files API carries the key in an `api-key` header instead. The host is built from your Foundry resource name, and the path gains an `/anthropic` prefix before `/v1/files`:

```bash
curl https://$ANTHROPIC_FOUNDRY_RESOURCE.services.ai.azure.com/anthropic/v1/files \
    -H 'anthropic-version: 2026-10-21' \
    -H "api-key: $ANTHROPIC_FOUNDRY_API_KEY"
```

Set `ANTHROPIC_FOUNDRY_RESOURCE` to your resource and `ANTHROPIC_FOUNDRY_API_KEY` to your Foundry key. The key is sent as the bare header value, with no `Bearer` in front of it. The `anthropic-version: 2026-10-21` header is the same one used when calling `https://api.anthropic.com/v1/files` directly.